**Is there a recommended sequence for building a feature with Claude Code?**

*Experienced dev here. I'd like a repeatable process rather than ad hoc prompting.*

Yes. The recommended Claude Code workflow has three steps, in this order:

1. **Feed context into Claude.** Find the files relevant to the feature and ask Claude to read and analyze them.
2. **Tell Claude to plan a solution.** Ask it to think through the problem and produce a plan, with no code yet.
3. **Ask Claude to implement the solution.** Do this once the plan is solid.

The order matters because each step feeds the next. In the final step, Claude writes code based on the context and the planning that you have already worked through together.